**The scan verdict changed, the timestamp did not**

On Monday a plugin's scan has no verdict yet. On Tuesday the verdict is there, but the plugin's timestamp is the same. That is expected in the Plugins API for Claude Enterprise, where a change limited to `content_scan` leaves the timestamp alone. A waiting version can be similarly quiet at the moment it is stored, moving the timestamp once it is served, so compare `latest_version_id` between runs to spot it. The timestamp, normally a signal of new content or a newly served version, is `updated_at`.